**`~/.claude.json`, `.mcp.json` and `claude mcp add` in Claude Desktop on 3P**

`~/.claude.json`, a project's `.mcp.json`, and the `claude mcp add` command are the three ways a user can define MCP (Model Context Protocol) servers on Claude Code's side. In Claude Desktop on 3P, defining a server this way doesn't guarantee that it loads in a Code session. Claude Desktop translates certain configuration keys, such as `managedMcpServers` and `allowedPluginMcpServers`, into Claude Code managed settings, and the policy from those keys decides which servers load.